The owner of a small bath-products workshop likes names that tell shoppers exactly what they are buying, and wonders whether that directness is a trademark problem. The knockout table in the `/ip-legal:clearance` skill, part of the ip-legal plugin in Anthropic's claude-for-legal repository, lists two relevant intrinsic bars, problems that kill a mark regardless of prior registrations. According to the table, a mark is generic when the term is the category itself, as with "Soap" for soap; Claude flags it when the mark names what the thing is. A mark is descriptive when it directly describes a feature, function, quality or ingredient; the flag goes up when a consumer reads the mark and knows what the product does without imagination. Either finding appears as a flag with a one-line reason, and an attorney decides.